Dmitri looks after build pipelines for an online bookshop. To keep things tidy, he plans one workflow file for pull request security reviews, weekly scans and manual runs, with step titles taken from each pull request's title.

The CI guide for the Claude Security plugin advises against this. It warns that a required check can turn green on a commit whose scan failed, for example through a manual run, a re-run, or another pull request with the same head.

Three of the guide's rules apply to Dmitri's plan. He should keep `schedule:` and `workflow_dispatch:` in a second workflow whose job has another name. The samples use `claude-security` for pull requests and `claude-security-scheduled` for the second workflow. He should run only one copy of the job on pull requests. And he should not build a step's name from a pull request's text.